An extension identifier in the Model Context Protocol (MCP) has the form `{vendor-prefix}/{extension-name}`, and it stays the same when the extension makes a breaking change. Issuing a new identifier, such as `io.modelcontextprotocol/my-extension-v2`, is reserved for a single situation: the old behavior and the new behavior must coexist under one protocol revision. A breaking change alone is not a reason to rename the extension.